# Incident timeline: a call accepted after the agent was archived

An operator of a self-hosted Claude Managed Agents server archived an agent at 14:02, yet the MCP gateway logged an accepted request for that agent at 14:04. This illustrative timeline explains why.

The agent reached the gateway with an agent token, a short-lived JSON Web Token (JWT) that the server signs to name the agent:

```yaml
mcp_servers:
  - type: url
    name: tickets
    url: https://mcp-gateway.example.com/tickets
    auth:
      type: agent_token
      audience: https://mcp-gateway.example.com
```

**14:01.** The agent called a tool. Every tool call and every tool listing gets a freshly signed token, and with `auth` it travels as `Authorization: Bearer <token>` instead of a vault credential.

**14:02.** The operator archived the agent. Archiving stops the agent's tokens, as does deleting the MCP entry from the agent. Neither step cancels a token that has already left the server.

**14:04.** A request arrived with the 14:01 token. Its `iss` matched the issuer URL, its `aud` matched the gateway's audience, `iat` was not in the future and `exp` still lay ahead, so those claim checks passed. A sent token lasts until `exp`, which by default is no more than 5 minutes.

The gateway had seen that `jti` before and rightly did not refuse it. One listing or call can span several requests that share a token, so repeats must be accepted.

**Follow-up questions.** Anyone in possession of the token can act as the agent at its audience until expiry. The team therefore confirmed two things: that it trusts the operator of every MCP server that receives tokens, and that the gateway calls each tool with its own credential and never forwards the agent token.